**Q: Which other MCP groups does the Inspector V2 team have to work with, and why?**

The Model Context Protocol (MCP) Inspector V2 Working Group has four related groups (WG stands for Working Group):

- **SDK WG:** Inspector Core, the Inspector's shared-code architecture, consumes the TypeScript SDK, so adopting SDK V2 requires coordination.
- **MCP Apps WG:** The two groups share surface area around client/app ergonomics and inspection workflows.
- **Authorization IG:** The connection is the authentication flows that Inspector exercises when connecting to protected servers.
- **Registry WG:** The overlap is the discovery and metadata surfaces that Inspector presents to users.